**Decision guide: using Claude in Microsoft 365 Copilot**

Claude models became available in Microsoft 365 Copilot on September 24, 2025. The questions below follow the options and conditions that Anthropic's announcement described on that date.

**Is the job a piece of in-depth research?** Researcher, Microsoft's reasoning agent, is the fit. Anthropic named a comprehensive quarterly report, an analysis of emerging product trends and a detailed go-to-market strategy as examples of work for Researcher powered by Claude Opus 4.1.

**Is the job building an agent?** Microsoft Copilot Studio is where users create and customize agents. With its multiagent systems and prompt tools, an agent builder can choose Claude for specialized tasks as the builder sees fit.

**Where do the models run, and under whose terms?** According to the announcement, Anthropic models used in Microsoft 365 Copilot are hosted outside Microsoft-managed environments. Anthropic's Terms and Conditions apply to them.

**Who takes the first step?** The organization's admin does. Getting started with Claude in Microsoft 365 Copilot begins with the admin enabling access to Anthropic models in the Microsoft 365 admin center.